**Does the tool's `name` change, or only its `type`?**

*Editing my Claude API request JSON to get off the legacy code execution tool. Which field do I touch?*

Only `type`. The edit to the tool definition is a single line:

```diff
- "type": "code_execution_20250522"
+ "type": "code_execution_20250825"
```

The resulting entry reads `{"type": "code_execution_20250825", "name": "code_execution"}`, and the current version requires no beta header.

The response side may take more work. An application that parses responses programmatically needs a review, because the result blocks differ after the switch. The API stops sending the legacy Python result type, `code_execution_result`, and sends `bash_code_execution_result` for Bash commands and `text_editor_code_execution_*_result` for file operations.